A freelance translator wants to get better at writing instructions for Claude. A colleague sent him a link to a GitHub course, but it opens with a warning sign, and he wonders where he should study instead.

The course is Anthropic's Prompt Engineering Interactive Tutorial (`anthropics/prompt-eng-interactive-tutorial`), and the warning answers his question. After saying that the tutorial is no longer maintained, the README sends readers to two places: "Prompting best practices" and Claude Academy, whose address is https://academy.claude.com. The reason for the redirect appears in the same notice: the tutorial was written for models that have been retired, and the repository will be archived on or after December 21, 2026. The translator's next step is to open Claude Academy or look up "Prompting best practices."